**Choosing the request for a Claude Tag domain entry task**

Changing an existing allow or block entry in a Claude Tag Bundle takes a `POST` to that entry's own path, `/domains/{domain_id}`. The same path reads the entry with `GET` and removes it with `DELETE`, whose response gives the removed entry's ID as `bundle_domain_id`. Creating an entry uses `POST /domains`, and listing them page by page uses `GET /domains`. Creating and updating both return the entry. An update goes here:

```
POST https://api.anthropic.com/v1/organizations/claude_tag/bundles/{bundle_id}/domains/{domain_id}
```

These are the Bundle domain endpoints of the Claude Tag API, a beta for Claude Enterprise organizations.